**Simplifying recruiting functions across a team**

Streamlined, simplified recruiting functions across a hiring team are the outcome that one Claude marketplace listing claims for its plugin. The listing credits that result to a conversational way of working, in which people handle candidate and position tasks in Breezy Hire through natural language with Claude. The plugin in question is Breezy HR MCP.